The `/pre-meeting` skill in Anthropic's Claude for Financial Advisors plugin has a rule titled "No stand-in holdings." Under it, no portfolio is saved to the analytics platform on positions the advisor did not supply. When a position would not resolve, a proxy for it is never Claude's own pick. An advisor asking Claude to choose one does not count as the advisor naming it.